# How to search for a holiday home with the Novasol plugin for Claude

Novasol is a holiday home search plugin in the Claude marketplace. These steps follow the behavior that its listing describes.

**1. Describe the trip.** Give Claude your destination, your dates, the number of guests, your budget and any features the home must have.

**2. Read the carousel.** The plugin surfaces matching homes as a ranked carousel, a set of results in order. It shows names, locations, prices, review scores, bedroom counts and pet policies.

**3. Adjust the search as you go.** The listing names four ways to refine on the fly, and says that the results update instantly:

- Change the dates.
- Shift the destination.
- Tighten the budget.
- Add amenities.

If the prices in the carousel are higher than you want to pay, tightening the budget is the relevant change. If you think of a feature that you left out of the first request, add it as an amenity.

**4. Look for the highlighted homes.** Standout properties are highlighted so that you can go straight to a property's card.

**5. Open the card.** The card is where the listing says you can see photos, full amenity lists and booking options. Use the full amenity list to check a home against the must-have features you gave Claude in the first step.